Old versions of files are what a genealogy society counts on when something gets removed by accident. It holds its own Amazon S3 bucket for a family-tree assistant on Claude Platform and asks the developer where Anthropic's roles can wipe a version for good.

The Enterprise Frontier Safeguards (EFS) Terraform setup file answers through `s3:DeleteObjectVersion`, the permanent-delete action. Four roles receive it, each on its own prefixes only:

| Role | Prefixes | Required source identity |
|---|---|---|
| media-erasure | `media/*`, `safeguards-data/media/*` | none in the policy statement |
| verify | `verify/*`, `safeguards-data/verify/*` | none in the policy statement |
| transcripts | `transcripts/*` | `anthropic-efs-transcripts-removal` |
| transcripts | `transcripts/test-setup/*` | `anthropic-efs-transcripts-check` |
| review | `review-cases/*`, `review-summaries/*`, `review-notices/*` | `anthropic-efs-review-removal` |

A source identity is the purpose named when the role is assumed. Separately, the bucket's lifecycle rules also remove versions. The published file is for review only; the society runs the one from the **Connect storage** dialog box.